**Why an open-ended prompt can keep an agent running**

A prompt like "improve this codebase" can keep a Claude Agent SDK agent working for a long time, whereas a well-scoped task is fine to leave uncapped. In an uncapped run, the loop continues until Claude finishes by itself. That is the behavior in Python and TypeScript whenever the run has no turn cap from `max_turns` / `maxTurns` and no spend threshold from `max_budget_usd` / `maxBudgetUsd`.